A reviewer handed a summary from Claude needs some way to trace its statements back to evidence. Prompting Claude to supply a quote and a source for each claim provides that trail and makes the whole response auditable. The name of this basic hallucination-reduction strategy is verify with citations. It helps limit hallucinations, which are false or context-inconsistent statements, but it doesn't guarantee their absence, and high-stakes details deserve their own check.